**Hosted pages from Claude Tag**

Claude Tag can publish a deliverable as a web page hosted on claude.ai. This fits outputs that people open, such as a dashboard or a status page. Claude posts the link in the Slack thread and updates the page when someone asks in that same thread. An example request:

```text
@Claude build a status page from the open items in this channel and post the link here.
```

Anyone with access to the Slack channel can open the published page.